To check open employee leaves in Anthropic's employment-legal plugin, an attorney has no arguments to pass. The leave data comes from one of two places: an HRIS (human resources information system) that has been connected, or a `leave-register.yaml` file. With either available, the bare command is all that is entered:

```
/employment-legal:leave-tracker
```

This invokes the plugin's `leave-tracker` skill.